**`display_name` as the only field in an update**

`display_name` can be the sole field in the body of Update Bundle Credential, the beta Claude API endpoint that edits a Claude Tag Bundle's credential. Sent alone, it renames the credential, and the secret does not have to be resent:

```json
{"display_name": "Internal billing API"}
```

Omitted fields, such as `allowed_hosts`, `auth` and `path_prefixes`, keep their values. Two cases do require the secret: an update that lets the credential match requests it did not match before, and an update that changes a setting in `auth`.